`client.beta.sessions.resources.add` attaches a resource to a beta Managed Agents session in the Anthropic TypeScript SDK. The method is named `add`, not `create`. It takes `sessionID` first, calls `POST /v1/sessions/{session_id}/resources`, and returns `BetaManagedAgentsFileResource`. Its companion, `client.beta.sessions.resources.list`, sends GET to the same path and returns `BetaManagedAgentsSessionResourcesPageCursor`.

```
client.beta.sessions.resources.add(sessionID, { ...params }) -> BetaManagedAgentsFileResource
client.beta.sessions.resources.list(sessionID, { ...params }) -> BetaManagedAgentsSessionResourcesPageCursor
```